Jurisdiction awareness, in the `employment-legal` plugin of Claude for Legal, means that the plugin knows which states an employer operates in and what is different about each. The plugin's README calls this "the whole point". It illustrates the idea with final pay: the plugin knows that California final pay is due on the last day, while in New York it is due on the next regular payday.